A legacy workspace API key on Claude Platform is a Developer API key that acts as no one. It is created with the **Linked account** setting at **Not linked**, and it works in the workspace where it was made until that workspace is archived. Because no person or service account owns it, the key keeps working after the people who set it up have left the organization. Replacing it provides better security and observability. Personal keys and service account keys differ here: each is tied to an identity and does not outlive its owner.